A remote MCP server and a GitHub repo bundling MCP servers and skills are the two things a developer on a paid Claude plan can offer as a plugin submission. Someone with a remote server points to it, while someone whose servers and skills are packaged together in a repository submits the repo. The tool that accepts either kind is the Claude directory submission portal, launched by Anthropic.